**A 500 on upload means nothing was saved, right?**

*I got a 500 from Create a version in Claude Platform's Plugins API. Server errors roll back, so I can just resend?*

Don't assume that. After a `5xx` on Create a plugin or Create a version, the files might have been stored, so check what the first attempt stored before going on. The same holds when the response was lost, or when an error might follow your own retry. The SDK and the `ant` CLI retry by default, up to three sends per call, and you see only the last response.

No endpoint accepts an `Idempotency-Key`, and a single version cannot be deleted, so a blind resend can leave a duplicate. One `5xx` is certain: `503` with `error_code: "registration_pending"` means the files were stored.